`process.stdout.write()` and token buffering are two display techniques for text streamed from the Claude API, and each suits a different target. In a TypeScript program that writes to standard output, `process.stdout.write()` flushes output so that each piece is displayed immediately:

```typescript
stream.on("text", (delta) => process.stdout.write(delta));
```

Here `stream` comes from `client.messages.stream()` in the Anthropic TypeScript SDK. Buffering applies to web UIs: consider collecting a few tokens before rendering, which avoids excessive DOM updates.